**`tools.mcp_toolset`**

A `tools.mcp_toolset` entry configures the tools of an MCP server on `anthropic_beta_bedrock_agent`, the Anthropic Terraform provider's resource for a Managed Agents agent on Amazon Bedrock. It has three optional attributes. `configs` is a list of per-tool configuration overrides, `default_config` is the default configuration for all tools from that server, and `mcp_server_name` is the name of the server.

```terraform
tools = [{
  mcp_toolset = {
    mcp_server_name = "docs"
    default_config  = { enabled = true }
    configs         = [{ name = "search", enabled = false }]
  }
}]
```